**We moved our C# app from Opus 4.8 to Claude Opus 5. We never set `Thinking`, so it's still running without thinking, right?**

Not anymore. Claude Opus 5 has thinking on by default. When a request from the Anthropic C# SDK omits the `Thinking` property of `MessageCreateParams`, Claude Opus 5 runs adaptive thinking, deciding for itself when and how much to think. The result is equivalent to sending `ThinkingConfigAdaptive`.

Your assumption was correct for Opus 4.8 and Opus 4.7, where leaving `Thinking` out meant no thinking. To run Claude Opus 5 without thinking, you now have to send `ThinkingConfigDisabled` explicitly, and it is accepted only at effort `high` or lower.